# Questions and answers: living with an interactive tool that Claude built

**Where does the tool show up?**
It appears in an artifact, a standalone and interactive output that Claude creates in its own dedicated window next to the conversation.

**Do I have to ask for an artifact by name?**
Usually not. When the request is for an interactive tool such as an anatomy explorer, Claude typically builds it as an artifact automatically, rendered and ready to use.

**What does Claude actually build?**
For the anatomy explorer described by Claude Academy, the result is a fully functional React application with the visual design, interaction patterns and educational content set out in the prompt. It is usable immediately in the artifact viewer.

**A tab stopped filtering. Do I need to read the React code?**
No. Paste the error message into the chat, or describe what you are seeing, such as "the Skeletal tab no longer filters" or "this structure won't highlight." Claude can trace the logic and identify the issue for you.

**Can the tool grow after the first version?**
Yes, by continuing the conversation. Follow-up prompts can add a quiz mode that tracks your accuracy and shows which systems you struggle with. They can also expand the detail, for instance with more body systems or a more detailed brain view.

**Can I get study materials in other formats?**
From the data in the explorer, Claude can generate a printable PDF study guide and a set of Anki-compatible flashcards that you can import. Ask it to keep the terminology and clinical correlations consistent with what is in the app.